Fewer wasted thinking tokens than Claude Opus 4.7 at an equal effort level is what Claude Opus 4.8 delivers once adaptive thinking is enabled, because Claude Opus 4.8 then reasons only when a turn calls for it. If no effort level is chosen, Claude Opus 4.8 runs at `high`. That value is the default of the effort parameter on every surface, the Messages API and Claude Code among them.